**Zoom Contact Center teams and user profiles: the granular OAuth scopes**

Anthropic's knowledge-work-plugins GitHub repository contains a Zoom plugin, in `partner-built/zoom-plugin`, for planning, building and debugging Zoom integrations with Claude. Its OAuth skill includes a reference file, `granular-scopes.md`, that pairs Zoom API endpoints with the granular OAuth scopes they use. The file gives developers.zoom.us/docs/integrations/oauth-scopes-granular/ as its origin and covers products such as Contact Center, Docs and Marketplace. A granular scope in this file is a colon-separated string, such as `contact_center:read:team:admin`, listed beside each endpoint.

The Contact Center Teams API has fourteen endpoints but only four scopes. All read endpoints share `contact_center:read:team:admin`, whether the call gets one team, lists teams, or lists a team's parent teams, child teams, agents or supervisors. The other three scopes divide the changes. Creating a team, assigning team agents and assigning team supervisors fall under `contact_center:write:team:admin`. Updating a team and moving a team fall under `contact_center:update:team:admin`. Deleting a team, unassigning team agents and unassigning team supervisors fall under `contact_center:delete:team:admin`.

Single user profiles follow a similar four-verb pattern, with one difference. Creating a user's profile takes `contact_center:write:user:admin`, getting it takes `contact_center:read:user:admin`, and deleting it takes `contact_center:delete:user:admin`. Both updating a profile and updating a user's status take `contact_center:update:user:admin`. The difference lies in listing: while a list of teams is covered by the same scope as a single team, a list of users' profiles is mapped to its own scope, `contact_center:read:list_users:admin`.